Priya, a graduate researcher, has survey responses on study habits and GPA sitting in a spreadsheet file. Her committee meeting is coming up, and she doesn't yet know which relationships matter. She is wary of settling on a story too early.

The Claude app fits this stage of the work. Priya uploads her CSV to a conversation and asks for a correlation matrix, a grid with one cell for each pair of variables showing how strongly the two are related. Claude builds the grid inline, right in the conversation, and makes it clickable. Every pair appears, and below the grid Claude flags the patterns worth a second look.

Those flags are a starting point, not conclusions. Priya clicks into the cells that interest her and keeps asking questions, so she sees what the data contains before she commits to a reading.